New instructions can normally reach an agent in Claude Managed Agents whether it is busy or at rest; they join a queue and are handled in order. The matching session statuses are `running` and `idle`. Input narrows to settle events (`user.interrupt`, `user.custom_tool_result`, `user.tool_result`, `user.tool_confirmation`), which resolve in-progress work, once the session is paused at its budget or waiting on the client. Those conditions are labeled `budget_reached` and `stop_reason: requires_action`. In the second one, a `user.message` usually gets through too if async tools are in use.